**ANTHROPIC_API_KEY and Claude Code authentication**

`ANTHROPIC_API_KEY` is an environment variable holding an API key, and when it is set on a system, Claude Code authenticates with that key instead of the person's Claude subscription. This override applies to Pro, Max, Ultra, Team, and Enterprise plans alike. The consequence is financial: Claude Code activity then produces API usage charges rather than drawing on the usage included with the subscription.